**Questions developers ask before building a Claude browser or desktop agent**

*Do I have to write the driver myself?*
No. The browser and computer toolset classes in Anthropic's Python and TypeScript SDKs are in beta, and both depend on a driver, the component that operates the browser or the desktop. Four companies publish drivers of their own for these toolsets: Browser Use, Browserbase, Daytona, and E2B. With one of them, an agent takes a few lines of code.

*My agent works only in webpages. Whose driver fits?*
Three partners serve the browser toolset. Browser Use has a driver for it, Browserbase offers its Stagehand driver, and E2B has one too.

*What if it needs a desktop, with a mouse and keyboard?*
That is the computer toolset, which Daytona and E2B cover. E2B is the one partner of the four with drivers for both toolsets.

*Is there code I can read first?*
GitHub hosts three partner projects:

- The Browser Use quickstart is in `browser-use/browser-use`, under `examples/integrations/toolsets-for-claude`.
- The Browserbase toolset has its own repository, `browserbase/claude-cua-toolset`.
- The E2B example is in `e2b-dev/e2b-cookbook`, under `examples/anthropic-computer-use-orangehrm-js`.

*Can I point a driver at the browser I use every day?*
Two steps come first for any browser that isn't a throwaway. Write a URL policy, the check that the SDK applies to `navigate` calls, because the SDK checks no URL when there is none. Then choose the browser profile with care: it shouldn't be signed in to any account whose data or actions you wouldn't hand to Claude. When a provider hosts the browser, also read Anthropic's guidance on remote and hosted browsers.